**The AI Fluency framework on Claude Academy**

AI Fluency is a framework for collaborating with AI safely and effectively. Claude Academy teaches it through a collection of resources called "Collaborating with AI".

The framework is known as the 4D framework because it has four parts, each beginning with the letter D:

1. Delegation
2. Description
3. Discernment
4. Diligence

A newcomer begins with "AI Fluency: Framework and foundations", which the collection places under the heading "Start here". This resource uses the four Ds to teach collaboration with AI that meets four standards: it should be effective, efficient, ethical, and safe. The two lists of four are easy to confuse. Delegation, Description, Discernment, and Diligence are the parts of the framework, while "effectively, efficiently, ethically, and safely" describes the way a person learns to collaborate by using them.

A second resource moves from the framework to specific behaviors. The tutorial "The 4 Ds of AI Fluency — Behavioral Indicators" sets out the full list of AI fluency behaviors that the Anthropic Education Report cites. It is designed as a quick reference. A reader can see what each behavior looks like and find specific tactics to try in day-to-day work.

The two resources therefore answer different questions. "AI Fluency: Framework and foundations" teaches how to collaborate with AI using the 4D framework, and the Behavioral Indicators tutorial is the place to look up an individual behavior and a tactic that goes with it.